A runner that writes `true` or a lone number as each case's score fits an eval with one metric. With several declared metrics, the same rows leave a `/claude-api build-eval` report showing dashes in all metric columns. The fix is a dict keyed by metric id, like `{"precision": 1.0, "recall": 1.0, "specificity": 0.0}`, with each id populated for each case. Text from a judge rubric can sit beside it in `explanation: {metric_id: str}`. The dict must be the value of `grade` on the `results.jsonl` row, since the adapter looks for scores nowhere else.